Mei administers Claude Enterprise for an engineering consultancy. She wants a rule that nobody holds a separate personal Claude account on the company's email domain, and she is tempted to switch it on for a day to see what happens.

The setting is domain capture, part of domain claiming on Enterprise plans only. To enable it, Mei goes to Organization settings > Organization and access, scrolls down to Security, and toggles on "Migrate accounts using your domain". This organization-level setting enforces that no non-Enterprise accounts can exist on the verified domain.

A one-day trial isn't possible, because domain capture can't be reversed once enabled. The admin UI displays a prominent confirmation before proceeding. Mei should first review the affected accounts and have the prerequisites fully in place: organization creation restricted on the domain, DNS domain verification complete, SSO actively enforced, and JIT provisioning or SCIM enabled.